`EnvironmentWorker.run()` does two jobs inside one process: it polls the work queue of a Claude Managed Agents self-hosted environment (`config.type: "self_hosted"`, where tools run on your own infrastructure), and it executes the tools for the sessions it claims. That design does not give each session a separate container. For per-session containers, replace it with a thin orchestrator built on the SDK's mid-level work poller, and have the orchestrator start a fresh container for every `work` item the poller yields.